A real-estate listing assistant looks up neighborhood news online and pulls comparable sales through the agency's own pricing function. Its developer wants a smarter model to weigh in on tricky valuations, and she assumes this means a separate service that runs between steps.

Claude Platform's advisor tool removes that extra service. It lets the executor (the faster model doing the work) consult a higher-intelligence advisor model mid-generation. On the Messages API, she adds a tool of type `advisor_20260301` to the `tools` array that already holds web search and the pricing function, because server-side and client-side tools compose with it. In one turn, the executor can search, ask the advisor and call her function, and the advisor's plan can steer which tool comes next.

The tool is in beta (header `advisor-tool-2026-03-01`) on the Claude API, Claude Platform on AWS, and Claude Models on Google Cloud (Anthropic managed).